The Files API, the Skills API, and Enterprise user management are now stable APIs, according to an entry in Anthropic's changelog on claude.com. The entry is titled "Files API, Skills API, and Enterprise user management are now out of beta." Anthropic said that because all three have left beta, developers can build on them as stable APIs. The Files API is served at `/v1/files` and the Skills API at `/v1/skills`, while the Enterprise user management change reaches the Admin API's group and custom role endpoints.